A manufacturer of office chairs sells to businesses and to shoppers on Amazon. Its sales director, Khalid Yadav, wants to know whether the business leads come from decision makers, and which chairs earn back their marketplace ad costs.

Windsor.ai for Paid Media, a plugin in the Claude marketplace, has a report for each channel. For LinkedIn Ads, it reports leads by company, job title, seniority and industry, which shows Khalid who is responding and how senior they are. For Amazon Ads, it reports ACoS (advertising cost of sales), ROAS (return on ad spend), search terms and products, which lets him compare chairs and the searches behind them. Both reports come from the same plugin, which handles ad campaigns on six platforms from one chat.